**Wildcards and special characters in Allowed API paths**

*I put `/api/*` in Allowed API paths to cover everything under `/api`. That's how wildcards work everywhere else, right?*

Not here. In the **Allowed API paths** of a Claude Tag authorization server connection, `*` isn't a wildcard. It matches only a literal `*` character, so `/api/*` won't cover everything under `/api`.

Several other things can't appear in a path at all (current behavior, may change): spaces, non-English letters, `..`, `//`, a part that ends with a dot, a backslash, or any of `%`, `?`, `#`, `;`, `@`, and `+`. That excludes percent-encoded text such as `%20` and query strings. Write plain paths like `/api/v1`.